### Our lease summaries from Claude are decent but generic. What lies beyond prompt engineering?

*We've rewritten the prompt a dozen times, and I've run out of ideas.*

One advanced option is fine-tuning. Instead of changing the instructions you send, you train Claude on a custom dataset that lines up with your own legal summarization needs, and Claude adapts to that use case. For a team that summarizes leases, the dataset would come from the team's own lease documents and its corrected summaries of them. Check the platform constraint before planning around it: fine-tuning Claude is currently offered only through Amazon Bedrock.